**"Identify the reusable pattern" as a content filter**

"Identify the reusable pattern" is the step that decides what goes into a new Agent Skill. It follows a session in which the developer solved a task by normal prompting with Claude A, the instance that helps write the Skill. The developer looks for context they supplied that would help on similar future tasks, especially information given repeatedly. After a BigQuery analysis, candidates include table names, field definitions, common query patterns, and filtering rules such as "always exclude test accounts."